**Hiding Claude.ai sign-in on earlier versions**

So that earlier Claude Desktop versions would also hide Claude.ai sign-in, the release of 2026-11-05, v4.23118.0, put an extra key into profiles exported from Setup. The addition applied to exports where Deployment mode was set to Third-party only, and the key those profiles gained was `disableDeploymentModeChooser`.